**Reading an Activity Feed response line by line**

`GET https://api.anthropic.com/v1/compliance/activities` is the Activity Feed endpoint of Anthropic's Compliance API. It reports an organization's authentication, chat, file, project, administrative, and platform activity, most recent first. A request with `limit=1` returns a body like this:

```json
{
  "data": [
    {
      "id": "activity_01DeFgHjKmNpQrStUvWxYzAb",
      "created_at": "2026-04-10T08:09:10Z",
      "organization_id": "org_01Wv6QeBcDfGhJkLmNpQrSt8",
      "organization_uuid": "abcdef01-2345-6789-abcd-ef0123456789",
      "actor": {
        "type": "user_actor",
        "email_address": "user@example.com",
        "user_id": "user_01TuVwXyZaBcDeFgH2JkLmN4",
        "ip_address": "192.0.2.34",
        "user_agent": "Mozilla/5.0..."
      },
      "type": "claude_chat_created",
      "claude_chat_id": "claude_chat_01CdEfGhJkMnPqRsTuVwXyZa",
      "claude_project_id": "claude_proj_01KGp4eZNug9ri4kE35RSppq"
    }
  ],
  "has_more": true,
  "first_id": "activity_01DeFgHjKmNpQrStUvWxYzAb",
  "last_id": "activity_01DeFgHjKmNpQrStUvWxYzAb"
}
```

**`data`** is the array of activities. This one identifies itself, its time, and its organization. The `actor` object says who acted, the outer `type` says what happened, and `claude_chat_id` and `claude_project_id` name the chat and project involved. Entries are ordered newest first, and activity ID decides the order when two share a `created_at`.

**The length of `data`** never exceeds `limit`, which defaults to 100 and can be raised to 5,000. It can be shorter than `limit` even when more activities remain.

**`has_more`** is therefore the field that ends paging. Continue while it is `true`, and stop when it is `false`.

**`first_id` and `last_id`** are the cursors. Sending `last_id` as `after_id` fetches the following page, which holds older activities because the feed runs newest first. Sending `first_id` as `before_id` goes back a page. The parameter chooses forward or backward through the pages, while the endpoint's sort order decides what that means in time. Chats in the Compliance API sort oldest first, so "after means older" describes activities specifically.